**`custom_tool_use_id` in a reply to a workflow run's thread**

`custom_tool_use_id`, like `tool_use_id`, is sufficient by itself to answer a tool call made by a thread of a dynamic workflow run in Claude Managed Agents (beta). Such calls reach the client on the primary thread's stream, which is the session-level event stream. They come in three kinds: custom tools, tool confirmations, and sandbox tools when the sandbox is self-hosted. The event also has a `session_thread_id` that names the calling thread, but the answer doesn't have to include it.